An on-call engineer at a publishing house keeps getting paged whenever an agent pauses, with no hint of why. He wants alerts that separate "finished", "needs a person", "out of money" and "broke".

Claude Managed Agents reports this through session events. `session.status_idle` carries a `stop_reason` such as `end_turn`, `requires_action` or `budget_reached`, which covers his first three cases. Failures arrive as `session.error`, with a typed `error` plus a `retry_status`.

The other status events are `session.status_running`, `session.status_rescheduled` and `session.status_terminated`. Changes to the session appear as `session.updated` and `session.deleted`. `session.usage` gives a cumulative usage and list cost snapshot right before every idle, and multiagent sessions add `session.thread_*` events. He can route pages by `stop_reason` rather than alerting on every idle.